**New to Claude Code. Does the layout of my CLAUDE.md matter, or can I just write a few paragraphs?**

Layout matters. CLAUDE.md is the markdown file where you give Claude Code instructions that persist across sessions, and Claude follows organized sections more easily than dense paragraphs. Put related instructions together under a markdown header and write each one as a bullet:

```text
# Code style
- Use 2-space indentation

# Testing
- Run `npm test` before committing

# Layout
- API handlers live in `src/api/handlers/`
```

If you've already written long prose, sort its points by topic, give each topic a header, and turn the individual rules into bullets.